Headers, heroes, buttons, feature rows, dividers and footer variants can each be designed as a reusable piece of an HTML email with the Email Template Design – Automations.app plugin. Its Claude marketplace listing describes these pieces as portable template blocks and reusable modules. Among the plugin's 13 skills, the one assigned to this design work is `email-template-blocks`.